**Which organizations can manage Plugins by API**

Two conditions decide whether an organization can manage Plugins programmatically, for example to roll one back to an earlier version: it must be a Claude Enterprise organization, and it must not have HIPAA readiness enabled. An organization on Claude Platform (Claude Console) is excluded. These limits apply to the whole Plugins API, including its Update Plugin endpoint at `POST /v1/organizations/plugins/{plugin_id}`.